An operations manager asks a contractor for an in-chat graph of monthly revenue, and adds one requirement: Claude should be able to go on discussing the numbers while the graph is on screen.

The widget-templates reference of the `build-mcp-app` skill (mcp-server-dev plugin, anthropics/claude-plugins-official) addresses this for display-only MCP app widgets, which render a chart or preview and send no message back. It says the tool should return a text summary alongside the widget's data, so that Claude can keep reasoning while the user sees the visual. Its `show_chart` example puts the sentence first and the points after it:

```typescript
return {
  content: [{
    type: "text",
    text: `Revenue is up ${data.change}% over the ${range}. Chart rendered.\n\n` +
          JSON.stringify(data.points),
  }],
};
```

The summary states the change and the period in words, and the widget draws the points.